**Q: How does the Brand Voice plugin's discover-brand skill structure a search in Atlassian Confluence?**

It works at three levels, on the premise stated in Tribe AI's search strategies that enterprises often store official brand documentation in Confluence spaces. At the space level, it searches spaces named "Marketing", "Brand", "Communications" or "Sales Enablement", and checks for spaces labeled "brand", "style-guide" or "guidelines". At the page level, it uses queries such as "voice and tone guidelines", "content standards" and "editorial guidelines", along with "brand style guide" and "messaging framework". At the template level, it searches for "email template", "proposal template" and "presentation template".